**My coding assistant is upgrading our Python project from `anthropic` 0.x to 1.x using a guide, and it noticed the SDK repo's `MIGRATION.md` says something different about one change. What should I tell it to do?**

Tell it to follow `MIGRATION.md`. That file, kept in the repository of Anthropic's `anthropic` Python SDK, is the authoritative list of what changed between 0.x and 1.x, and it overrides any upgrade guide wherever the two disagree.

Have the assistant mention the disagreement in its report, so that reviewers know why the edit departs from the guide. It also pays to fetch `MIGRATION.md` whenever you can during the upgrade, since conflicts only come to light when you have both in front of you.